**Why an npm install of Claude Code may be unable to update itself**

Automatic updates can't work for an npm installation of Claude Code that requires `sudo`. The self-update step calls npm with no `sudo`, which leaves such an install without a way to upgrade on its own. Permission problems and security risks are two further possible consequences of installing this way. The command to avoid is `sudo npm install -g`; the `@anthropic-ai/claude-code` package belongs in a global install made without `sudo`.